**Five misconceptions about Claude in Amazon Bedrock**

Claude in Amazon Bedrock serves the Messages API on the `bedrock-mantle` endpoint. Each claim below about it is wrong.

**"It is the same thing as Claude Platform on AWS."** They are separate. Anthropic operates Claude Platform on AWS, which bills through AWS Marketplace. Claude in Amazon Bedrock runs on AWS-managed infrastructure.

**"One access rule covers every Claude model."** Amazon Bedrock sets criteria model by model. Any Amazon Bedrock customer can get Claude Haiku 4.5, Claude Sonnet 5, Claude Opus 4.7, Claude Opus 4.8, Claude Fable 5 and Claude Fable 5.1. For other models, the AWS console shows the criteria under Amazon Bedrock model access.

**"Long-lived access calls for a long-term bearer token."** A bearer token is a credential sent in place of a request signature, and AWS recommends the long-term type only for exploration. The most secure long-lived option, and the recommended one, is a Bedrock service role with AWS-managed keys. An AWS administrator provisions that role and gives developers `iam:PassRole` on its ARN. Bedrock then assumes the role for the developer at the time of the API call.

**"Every bearer token expires eventually."** A long-term token is valid until its expiration date, and one that has no such date never expires. It acts with the permissions of the IAM user that it belongs to.

**"Bearer tokens come only from the console."** The Amazon Bedrock console generates both types, short-term and long-term. For short-term tokens there is a second route: AWS's token generator libraries can create them too.